**Q: I heard Claude's PDF support is HIPAA eligible, so I take it that holds however the PDF gets there, including upload-and-reference?**

The delivery method matters. PDF support on Claude Platform is HIPAA eligible for PDFs sent inline through the Messages API. That eligibility does not extend to PDFs sent through the Files API, where you upload a document and then refer to it by `file_id`.

A base64 source carries the PDF in the request itself. In Python, with `pdf_data` holding the base64-encoded file, the block is:

```python
document_block = {
    "type": "document",
    "source": {
        "type": "base64",
        "media_type": "application/pdf",
        "data": pdf_data,
    },
}
```

A `document` block whose source is `{"type": "file", "file_id": file_upload.id}` goes through the Files API and falls outside that HIPAA eligibility.